**Q: We switched Inference hooks back on for our Claude Enterprise org. We were enforcing before, so inspection resumed automatically, didn't it?**

It didn't. Turning on **Allow for your organization** unlocks the Inference hooks settings page, and it always forces **Enforce verdicts** off. Allowing the feature never starts inspection by itself. A configuration that had enforcement on earlier stays uninspected, with nothing sent to your AI security server for an allow or deny verdict, until you turn **Enforce verdicts** back on.

The **Allow for your organization** switch is in claude.ai: open **Organization settings**, go to the **Data and privacy** page, and find the **Inference hooks** section.